# Code intelligence plugins in Claude Code

Locating a symbol in a large codebase is expensive when Claude Code has to search for it. Working out where a function is defined, or everywhere it gets called, can take many file reads and grep calls. A code intelligence plugin offers a shorter route. It connects Claude to a language server, and through that connection Claude can jump to a definition, find the references to a symbol, and surface type errors directly instead of scanning the tree.

The official plugin marketplace carries these plugins for TypeScript, Python, Go, Rust, and other common languages. The plugin alone is not sufficient, because the language server binary for that language must also be present on each developer's machine.

In a terminal, installing takes two steps. Run `claude` to start Claude Code, then type the install command at Claude Code's own prompt. For TypeScript the command is:

```shell
/plugin install typescript-lsp@claude-plugins-official
```

The VS Code extension and the desktop app can install these plugins as well.

## How it relates to other context settings

Two other Claude Code settings address context cost from a different side. `claudeMdExcludes` skips CLAUDE.md instruction files by path or glob pattern so that they never load. `Read` deny rules in `permissions.deny` block Claude from opening paths such as vendored dependencies or committed generated code. Both of these keep irrelevant content out of context, but neither one helps Claude find a definition in the code that is left. Code intelligence handles that part, sparing Claude from reading through the remaining files to locate a definition. For that reason the three work well together in a monorepo.